Signing in to Claude Code depends on getting its OAuth sign-in URL into a browser, and several things can get in the way. Over a remote or SSH connection, the browser may launch on the wrong machine, so take the URL shown in the terminal and open it locally. The browser may also never open, or a narrow or SSH terminal may wrap the link so that it can't be clicked. For those cases, press `c` to put the URL on the clipboard and paste it manually.